Agents and clients that use the Model Context Protocol (MCP) could set up guardrails to enforce physical constraints if physical values carried more description: a unit of measure, dimensional information, a quantity kind, and the uncertainty attached to what a tool receives or returns. How to represent these things is an area of discussion called "Quantities, units, uncertainty", and it falls within the scope of the MCP Scientific Computing Interest Group.